**Decision guide: tool features and the Anthropic Java SDK version behind each**

Tool support in the Anthropic Java SDK accumulated between March and June 2026. Find the tool that the application uses, then compare its release with the version installed.

**If the application uses memory tools,** client support dates from 2.16.0 (2026-03-06). The next feature release, 2.17.0 (2026-03-16), reflected the general availability of the thinking display setting, so teams that want both should count from 2.17.0.

**If it uses the advisor tool,** the date is 2026-04-09. Versions 2.23.0 and 2.24.0 came out that day and both listed the advisor tool as an addition. It was added as a beta tool in each case.

**If it works with MCP (Model Context Protocol) tools,** the SDK's MCP tool helpers were added in 2.32.0 (2026-05-13). That release also brought support for the cache diagnostics beta and the `BetaManagedAgentsSearchResultBlock` types.

**If it needs code execution,** look at the dated tool name. Support for `code_execution_20260120` was added in 2.42.0 (2026-06-18).

**If it needs web fetch,** the tool version matters again. The 20260318 version of web fetch was added in 2.45.0 (2026-06-29).

The date inside a tool's version is not the date on which the SDK started to support it. The name `code_execution_20260120` carries a January date and the 20260318 web fetch a March date, yet both reached the Java SDK in June 2026. A release from April 2026, such as 2.24.0, predates support for both.

When several tools are combined, the latest release wins. An application with memory tools, MCP tool helpers and the 20260318 web fetch needs 2.45.0 or later.